`per_review_limit_usd` and `repo_monthly_limit_usd_cents` are the two spend limits reported by the Claude Compliance API's `claude_code_review_config_updated` activity, and they differ in both type and unit. `per_review_limit_usd` is a string holding the Claude Code Review per-review spend limit in USD. `repo_monthly_limit_usd_cents` is a number holding the default monthly Code Review spend limit in US cents. That default covers each repository without a limit of its own, and the field is absent when no default is set.